**I've installed a pile of skills in Claude Code and suspect some are eating context without ever being used. Can I see which?**

Inside a Claude Code session, type:

```text
/skill-doctor
```

For each installed skill, `/skill-doctor` shows two things: what the skill costs in context, and how often Claude has invoked it. Reading those side by side tells you which skills take up context while seldom being called. Note where it runs. Unlike `claude plugin validate`, which you run in your terminal to check a plugin's files, `/skill-doctor` is entered within a session of Claude Code, Anthropic's command-line coding tool.